**Code review: updating a Managed Agents coordinator (Python SDK)**

The change under review defines a lead agent in Claude Managed Agents (beta). It uses `multiagent_20261001`, a type available everywhere the feature runs except Amazon Bedrock.

```python
lead_agent = client.beta.agents.create(
    name="Engineering Lead",
    model="claude-opus-5-6",
    tools=[{"type": "agent_toolset_20260401"}],
    multiagent={
        "type": "multiagent_20261001",
        "subagents": {
            "type": "enabled",
            "predefined_agents": [
                {"type": "agent", "id": reviewer_agent.id},
            ],
        },
    },
)

session = client.beta.sessions.create(
    agent=lead_agent.id,
    environment_id=environment.id,
)
```

**Comment 1: stale reviewer.** The pull request description assumes that edits to `reviewer_agent` reach the lead automatically. They don't. This create call snapshots the lead's configuration, and the reviewer stays at the version resolved now. The rollout plan needs a step that updates the lead so its `subagents.predefined_agents` list references the new reviewer version. Renaming the lead or changing another field without sending the list preserves the old pin.

**Comment 2: geography.** The reviewer's definition sets `inference_geo` in its `model`, while this lead pins nothing. Expect a 400 validation error on save. Either pin the same inference geography on the lead and every listed agent, in the `subagents` and `workflows` lists alike, or remove all pins. A session-create override that changes a pin gets checked the same way.

**Comment 3: who gets work.** The session call is correct: it references the lead, which delegates to listed agents as needed. Inline agents, the unsaved kind defined during delegation, remain on. If the intent is listed agents only, disable `inline_agents` in both `subagents` and `workflows`, with at least one agent listed in each.